**Q: Building a per-provider lookup table for Claude Sonnet 4.6 model IDs. How many distinct values do I need?**

Two. Five platforms share one ID for Claude Sonnet 4.6, and Amazon Bedrock (bedrock-runtime) has its own:

| Platform | Model ID |
| :---- | :---- |
| Claude API | `claude-sonnet-4-6` |
| Microsoft Foundry | `claude-sonnet-4-6` |
| Claude Platform on AWS | `claude-sonnet-4-6` |
| Claude Models on Google Cloud (Google managed) | `claude-sonnet-4-6` |
| Claude Models on Google Cloud (Anthropic managed) | `claude-sonnet-4-6` |
| Amazon Bedrock (bedrock-runtime) | `global.anthropic.claude-sonnet-4-6` |

Keep the two AWS-related rows separate in your table. Claude Platform on AWS takes the plain `claude-sonnet-4-6`, while Amazon Bedrock (bedrock-runtime) takes `global.anthropic.claude-sonnet-4-6`.